A task's TTL (time to live), carried in the `ttlMs` field, sets when an MCP server may clear the task away under SEP-2663, the Tasks Extension proposal created 2026-04-27. At any point after the TTL elapses, the server MAY mark the asynchronous task as `failed`. Having done so, it MAY delete the task at any time. Both steps are permissions rather than obligations. SEP-2663 has Final status and preserves the design as accepted, while the current Model Context Protocol specification states the authoritative rules.